A program that wants Claude's reply in a shape it defines can describe that shape as a JSON schema and send it with the Claude Messages API request. The schema is wrapped in an object, under the key `schema`, alongside `"type": "json_schema"`:

```json
{
  "type": "json_schema",
  "schema": {
    "type": "object",
    "properties": {"city": {"type": "string"}},
    "required": ["city"]
  }
}
```

This wrapper object is the value of `format` inside the `output_config` body parameter, and the feature is known as structured outputs.